The Linux host at a shipyard has no access to `api.anthropic.com`. The engineer connecting the parts-inventory MCP server to claude.ai must decide who makes the proxy's certificate.

A Claude Enterprise MCP tunnel's proxy, `mcp-proxy`, needs a server certificate from a certificate authority (CA) that the tunnel trusts. Choose the first option that fits:

1. **Your own server certificate**, when the CA key must stay out of the deployment. You create a dedicated CA, and you issue and renew the certificate.
2. **Your own CA**, when the deployment can't have a setup token or access to `api.anthropic.com`. You create the CA, and its key is in the deployment.
3. **Setup token**, when neither fits. The CA key is in the deployment.

The shipyard can keep the key in the deployment, so option 2 applies. Options 1 and 2 are "your own certificates," so the Owner skips the setup token.